**I lead engineering at a firm in Japan. Which Japanese companies had their own talks on the Code with Claude Tokyo agenda, and on what topics?**

Six sessions by Japanese companies were scheduled at Anthropic's Code with Claude event in Tokyo, each presented in Japanese. On the main stage, Rakuten Group had "Rakuten's AI-nization: Autonomy × empowerment", Mizuho Financial Group had a talk on building an AI-native engineering organization, and Nomura Research Institute had one on picking models with business-task benchmarks in a continuous eval loop. The breakout stage listed CyberAgent / MG-DX on moving from "AI-assisted" to "AI-delegated" development, freee on "Rebuilding SaaS for AI", and Mercari on moving toward human-on-the-loop, AI-native software development.